**The `drop_block` test session for Claude Fable 5.2 migration**

`prefix_mismatch_behavior: "drop_block"` makes the Claude API drop thinking blocks invalidated by edits to `system`, `tools`, or earlier messages and continue the request. It is the basis of the migration test for code that builds the `messages` array itself:

1. Send the `thinking-binding-controls-2026-08-01` value in the `anthropic-beta` header.
2. Set `thinking.block_binding.prefix_mismatch_behavior` to `"drop_block"`.
3. Run a session and log `input_transformations`.
4. Fix every `prefix_binding_mismatch` entry.